**Decision guide: does this process suit an AI agent?**

These questions draw on Anthropic's guide "Building Effective AI Agents."

**Can the exact steps be set in advance?** If they can't, the process is the kind of complex operation where the guide finds agents particularly valuable for scaling. Its examples are incident response, data analysis, customer onboarding flows, and development workflows where automated testing supplies feedback loops for iterative problem-solving.

**What should control the decisions?** In a traditional workflow, predefined code paths orchestrate the AI interactions. An agent instead holds dynamic control over its own decision-making, adapting as environmental feedback and intermediate results arrive.

**Is there a precedent for heavy manual review?** The guide cites a retail bank where AI agents transformed the creation of credit risk memos. Relationship managers used to spend weeks manually reviewing ten different data sources. With agents, the work delivered productivity gains of 20 to 60 percent, and credit turnaround time fell by 30 percent.

**What needs planning next?** The guide covers these areas:

- Architecture patterns, from single agents to multi-agent orchestration, matched to the specific problem.
- Technical requirements, including API capabilities, tool integration and memory management.
- Security and compliance frameworks for protecting sensitive data and managing the risks of autonomous systems.
- Implementation strategies for teams and infrastructure that scale with model improvements.
- Future-readiness indicators for systems that grow more powerful as models improve, without growing more complex.